**`client.files.list()` in the Claude Files API**

`client.files.list()` is the Python SDK method for the Claude Files API list endpoint, which retrieves your uploaded files with the newest first. Results are paginated. The `limit` parameter caps how many files one request returns: it defaults to 20, and its maximum is 1,000.

```python
import anthropic

client = anthropic.Anthropic()
files = client.files.list()
print(files)
```